Before planning to have mismatched thinking blocks dropped from a Claude API request, confirm which kind of thinking the request uses. That handling is available only with `adaptive` thinking. It comes up, for example, when a running conversation's `system` or opening message changed earlier, or when one model runs the preserved-thinking prefix check on another model's blocks. The setting in question is `prefix_mismatch_behavior` with the value `"drop_block"`.